# The life of a worktree session in the Claude Desktop Code tab

A Code tab session in Claude Desktop can run in a worktree, a separate checkout of the project's Git repository with its own branch. Two releases in September 2026 changed where such a session gets its configuration, how long the checkout survives, and what deletion removes.

**Configuration.** Version 2.16120.0 (2026-09-29) changed worktree sessions to read project settings, hooks and MCP servers from the project folder that the user opened. The branch checked out in the worktree stopped being the place they came from. Where the session runs outside the opened folder, that folder's `.claude` config and `.mcp.json` are read-only. The behavior applied to Claude Code 2.1.275 or later, and the release extended it to Windows SSH hosts. On those versions, a hook added only on the worktree's branch is not the one that the session reads.

**Cleanup.** The same release tied cleanup to archiving. A session's worktree is kept until the session is archived, however long it sits idle. Worktrees that the user or the Claude Code CLI creates under `.claude/worktrees` are never removed by the app.

**Deletion.** Five days earlier, v2.9939.2 (2026-09-24) widened what deleting a session does. Deletion began to remove the session's Claude Code transcript and related files from the computer as well. As a result, this command can no longer reopen a deleted session:

```
claude --resume
```

A developer who plans to continue a conversation from the terminal has to keep the session and not delete it.